**Reusing one Claude Code setup in several projects**

Adding a directory does not import most of its `.claude/` configuration, so reuse across projects takes another route. For a setup that a team should install, package it as a plugin. If the configuration already sits in one folder, start Claude Code from that folder. To have subagents, output styles or settings present in every project, store them in `~/.claude/agents/`, `~/.claude/output-styles/` or `~/.claude/settings.json`, an approach known as user-level configuration.